A freelance developer has a working Python script in which Claude can magnify parts of circuit schematics. Her client now wants Claude to have a second ability alongside it, and she expects to write an if/else chain that routes each request to the right function.

No routing code is needed with the tool runner in the Anthropic Python SDK, the beta `client.beta.messages.tool_runner` that executes tool calls in a loop. As the Claude Cookbook zoom-tool notebook explains, she decorates another function with `@beta_tool`, which builds its schema from the signature and docstring, and adds it to the `tools` list. The runner dispatches calls by name. In this sketch, `zoom` is her existing decorated function and `lookup_part` is her own new one:

```python
from anthropic import beta_tool

@beta_tool
def lookup_part(label: str) -> list:
    """Return notes about a component.

    Args:
        label: The label printed on the schematic.
    """
    return [{"type": "text", "text": my_notes[label]}]

runner = client.beta.messages.tool_runner(
    model=model, max_tokens=8192, tools=[zoom, lookup_part],
    messages=messages, max_iterations=20,
)
```